**`ending_at`: default value and maximum span**

`ending_at` closes the date range in Claude Platform's beta Usage and Cost Analytics API. When omitted, it defaults to the earlier of two moments: 31 days after `starting_at`, or the current time. No request may span more than 31 days. Grouping by claude.ai project or project tag brings separate limits on the range, the time bucket, and `ending_at` itself.